**Q: I added up `output_tokens` over all three iterations and got 2,143, but the top level says 531. Which is wrong?**

Neither. With the Messages API's advisor tool (beta), top-level `usage` fields sum the executor's iterations only. If the executor produced 89 and 442 tokens around a 1,612-token advisor call, the top level reports 89 + 442 = 531. Advisor tokens stay out because they are billed at a different rate.

The same summing applies to `input_tokens`, `cache_read_input_tokens` and the other fields. Each executor iteration re-sends the growing conversation, earlier output included, so the summed `input_tokens` is larger than any single prompt: 412 and 1,348 yield 1,760. Build cost tracking on `usage.iterations`, which gives the per-iteration breakdown.